**Interpreting "595 output tokens, 99 for thinking"**

A single run of an inventory agent on Claude Opus 5.5 logged 595 output tokens with 99 for thinking on its first turn, and 733 with 148 for thinking on its second. In each pair, the smaller number is a portion of the larger, so summing them would count the reasoning twice. The reasoning shows up again later, since subsequent Claude API requests in the conversation take it as input. In `usage` terms, `thinking_tokens` is a part of `output_tokens`.